**Q: I saw something called Atlassian Forge Skills mentioned alongside Claude. What is it, exactly?**

Atlassian Forge Skills is a plugin listed in the Claude marketplace on claude.com. Its listing describes it as a Forge app builder skill bundle, and it has two ingredients: skills focused on Atlassian Forge, and Forge MCP configuration. Both are packaged together and aimed at Atlassian Forge workflows. So it is a bundle for people building Forge apps, and a single plugin carries the skills along with the MCP setup.